**If `/semester-handoff` writes a thorough memo for each of my cases, do I still need to talk to the student taking over?**

You should, where that's feasible. The skill, from the legal-clinic plugin in Anthropic's claude-for-legal repository, lists replacing a conversation among the things it does not do. It treats the written memo as the record and says the outgoing student should also speak with the incoming student.

Its reasoning is that the two carry different things: "the memo captures facts; a conversation captures judgment and relationship context the memo can't."